**Could someone show me one record from the Compliance API local session list? I want to mock it.**

Here is an element of the `data` array from `GET /v1/compliance/apps/sessions/local` (Claude Enterprise):

```json
{
  "type": "compliance_local_session",
  "id": "clls_01HyLqMnOpQrStUvWxYzAbCd",
  "organization_uuid": "9a1e0000-0000-0000-0000-000000000000",
  "workspace_id": null,
  "user": {
    "id": "user_01HqRsTuVwXyZaBcDeFgHiJk",
    "email_address": null
  },
  "product_surface": "claude_code",
  "created_at": "2026-07-08T09:15:43Z",
  "updated_at": "2026-07-08T09:52:10Z",
  "tags": {}
}
```

Mock the populated cases too. `workspace_id` holds a workspace ID unless the session had no associated workspace, and `user.email_address` is `null` when the account was deleted or the user no longer belongs to an organization your key can read. `tags` is an object that may be empty or filled, as in `{"cost_code": "CC-4410"}`.